**Q: So if someone new shows up in a meeting, crm-autopilot asks about adding them as part of the same review, rather than as a separate approval?**

Right. In the cleanup example for crm-autopilot, a skill in Anthropic's Small Business plugin, Maria Chen (`maria.chen@acme.com`) attended the Apr 20 legal review meeting but is neither on the "Acme Q2 Expansion" deal nor in HubSpot. The skill lists this as item 6 of its review and proposes creating the contact and associating it with the deal. Contact creation is folded into the same approval cycle as the other proposed changes, so the user's single reply covers it, and the contact is created only once approved.